**Capabilities > Claude Code and Organization settings > Claude Code: enabling fast mode**

Capabilities > Claude Code is the Claude Console page where an admin at an API customer enables fast mode, the Claude Code configuration that makes supported models up to 2.5x faster at a higher per-token cost. Organizations on Claude AI Team or Enterprise plans use a different page, Organization settings > Claude Code (claude.ai/admin-settings/claude-code), and the person who makes the change there must be an Owner. Team and Enterprise organizations have fast mode disabled by default, so their members can't use it until an Owner has enabled it.